`pending` and `active` can each signal that a platform should stop zero data retention (ZDR) for a marked end customer. In `programs.efs.status` (`Programs.Efs.Status` in C# and Go), `pending` is a trigger when it follows an earlier `active`. The value `active` is a trigger when the `data_retention_exemption` feature has stayed `inactive` for more than a few minutes. For that `active` case the platform keeps the mark, as removing it ends the customer's Enterprise Frontier Safeguards (EFS) approval.